"Can the certificate wait until after the demo?" A junior developer at a bicycle rental company hopes to show Claude querying private dock-availability tools on Friday and tidy up the rest later.

It cannot wait. The company is using an MCP tunnel on Claude Platform, the research preview that connects a workspace to private Model Context Protocol (MCP) servers. Anthropic does not connect to a tunnel until a certificate authority (CA) certificate is registered for it, so without that step the demo has no traffic to show.

How the CA gets registered depends on the way the tunnel stack authenticates:

- **Programmatic access:** the stack generates the CA certificate and registers it automatically, so nothing is done by hand.
- **Manual setup:** the developer registers the CA in the Claude Console and also provides a server certificate signed by that CA.